**Does Claude Code ignore the operating system's certificates?**

*I've always assumed Claude Code skips the OS trust store, so I tell every developer to set `NODE_EXTRA_CA_CERTS` for the private CA on our Claude apps gateway. Is that really needed?*

Not on a current runtime. Claude Code reads the OS trust store by default on the native binary and on Node 22.15 or later, and the `CLAUDE_CODE_CERT_STORE` variable controls that behavior. So when your private certificate authority is already installed in the OS trust store, the thing to check is that developers run the native binary or Node 22.15 or later. `NODE_EXTRA_CA_CERTS`, set to the CA certificate PEM before launch, is the fix when the CA isn't in the OS trust store.